# Quick-reference card: when an async tool loop doesn't get a plain answer

This card is for Claude Messages API loops that use async tools. Such requests have the wait tool (Claude's way to wait for running calls), running results (the call is in progress), or late results (sent after a running result).

## Claude refuses

These rules hold for any request with the wait tool, a running result, or a late result.

| Fallback method | What async tools change |
| --- | --- |
| Models listed in `fallbacks` | Every one must support async tools, or the request returns a 400 error. |
| `fallbacks: "default"` | The API skips fallback models without support. If none is left for the refusal's category, the refusal stands. |
| Fallback on the client side | The model that you switch to must support async tools. |

A listed model without support fails the request, whereas the default setting passes over such a model. The default can therefore end with no fallback, so keep code that handles a refusal.

## A server tool or MCP connector call is unfinished

Here the response has a `server_tool_use` or `mcp_tool_use` block with no result. Read `stop_reason`:

| Value | Next request |
| --- | --- |
| `pause_turn` | Return the response with no `user` message after it. |
| `tool_use` | Put the answers to its `tool_use` blocks in one `user` message, and don't hold a wait call. |
| Anything else, such as `max_tokens` | Omit the response from `messages`. |